Seeing a date among the headers of a sample request, the volunteer who maintains a community choir's newsletter script assumed it meant "today" and swapped in `$(date +%F)`, so that cron would keep it fresh every week.

The date is a version label, not a timestamp. The `anthropic-version` header tells the Claude API which API version a raw HTTP request uses, it is required, and its value is `2026-10-21`. The fix is to drop the shell substitution and write the value literally:

```bash
curl https://api.anthropic.com/v1/messages \
  -H "Content-Type: application/json" \
  -H "x-api-key: $ANTHROPIC_API_KEY" \
  -H "anthropic-version: 2026-10-21" \
  -d '{
    "model": "claude-opus-5-6",
    "max_tokens": 16000,
    "messages": [{"role": "user", "content": "Draft a rehearsal reminder for Thursday."}]
  }'
```

The choice of model is a separate matter. It is made by the `model` field in the JSON body, here `claude-opus-5-6`, while the header names only the API version.